**Q: I'm trying to make my Claude Code usage last longer. Asking for a plan first seems like an extra step that burns more tokens. Wouldn't it be cheaper to let it just write the code?**

For a big change, the plan is the cheaper route. A plan from Claude Code costs a few hundred tokens. Compare that with a wrong 400-line diff: it costs thousands of tokens to produce, and once you revert it, thousands more to regenerate. On top of paying twice, you spend extra turns explaining what went wrong.

Reviewing a short plan lets you catch the misunderstanding before any of that code is written. The recommended threshold is any change touching more than two or three files; for those, switch to Plan Mode or simply ask Claude for a plan first.